Lucia, a bootcamp graduate, wants to get through the Model Context Protocol (MCP) chatbot lessons in Claude Academy's course "Building with the Claude API" over a weekend. The chat prompt appeared on her first run, and she is tempted to skip testing to save time.

The course advises matching how carefully one verifies to the cost of being wrong. Here the comparison is lopsided: a broken setup costs her every later lesson built on top of it, while checking costs two questions. The first is something verifiable on sight, like "what's 1+1?", where she confirms that the answer is 2 and so proves that the API key, dependencies and chat loop work. The second is something like "what do the documents say?", where she notes that the model answers on its own because the document tools are not built yet.